**Debugging a reply that came from an unexpected model**

Who answered, where the switch happened, and whether a backup ran are separate questions, and a Claude Messages API response answers each in its own place. The answering model is the top-level `model`. The point of the switch is a `fallback` block in `content`, whose `from`, `to` and `trigger` fields describe the handover. Evidence that a backup ran is a `fallback_message` entry under `usage.iterations`. Together these are the marks of server-side fallback, the beta feature that retries refusals on another model.